**Q: I assumed I'd need something like `"action": "ask"` to hand a question back to the human. My Claude Code hook should only deal with some MCP requests and pass on the rest. What do I return?**

Return nothing. The actions for an `Elicitation` hook, the Claude Code hook that runs when an MCP server requests user input, are `accept`, `decline`, and `cancel`. Passing the request along takes no action at all: print no output and exit with code 0. Claude Code then shows its normal interactive dialog, the user responds there, and the MCP server receives whatever the user answered.

This makes selective hooks simple to write. Print a `hookSpecificOutput` object only inside the branch that recognizes a request, and let the script finish silently in every other case.